**`workflow_run.status_ended`, `result`, and the turn that follows**

`workflow_run.status_ended` is always the last `workflow_run.*` event of a workflow run (an execution of an agent-written program) in Claude Managed Agents (beta), and it includes `result`. The agent then gets a turn to read the outcome. That turn is delayed at the budget or while the primary thread waits on your client, although async tools let the agent read the outcome while a call waits. It might not come after an interrupt, and it never comes after an archive or termination.